`valid` is the boolean that states the outcome in a Validate Plugin Marketplace Archive report. It is true when `marketplace.json` is well-formed and no plugin would be skipped, and warnings never make it false. The HTTP status does not carry this verdict, since a 200 response from `POST /v1/organizations/plugin_marketplaces/validate_archive` can contain:

```json
"valid": false
```

An archive that cannot be read as a marketplace is reported this way, not refused. The Plugins API is restricted to Claude Enterprise organizations, leaving out Claude Platform (Claude Console) organizations and any with HIPAA readiness enabled.